A chemistry teacher has the code for a lab-report feedback tool finished except for one blank: the secret that lets it talk to Claude. He has never had an account.

The blank is filled by a Developer API key, obtained in four steps:

1. Go to the Claude Console at platform.claude.com and sign in, or create an account.
2. Open the API keys page, `platform.claude.com/keys/api-keys`.
3. Click **Create key**, name the key, and set **Expires** (how long it lasts, unchangeable later), **Linked account** (who it acts as) and **Scope** (the workspace it works in). If other ways to connect appear first, click **Somewhere else**.
4. Copy the key, which is shown in full only once, and store it safely.

His role must allow key creation. These steps apply to the Claude API rather than to cloud platforms.